**`--hook-label` and `--metadata` for Claude Code self-hosted runners**

`--hook-label` is a flag that Claude Code 2.1.328 added to `claude self-hosted-runner orchestrator`. It hands chosen session labels to the `spawn-runner` hook. Its companion, `--metadata key=value`, was added to `claude --environment` and labels a session for that hook. The release also changed `CLAUDE_RUNNER_SESSION_UUID` and `CLAUDE_CODE_REMOTE_SESSION_UUID` so that both are set for the session and for its `checkout`, `post-session` and `spawn-runner` hooks.